Everything at a concert-ticketing company ships to a Kubernetes cluster, including a tool server that looks up venue seating maps. Support agents currently paste map data into claude.ai by hand, since the server has only an internal address.

An MCP tunnel in Claude Enterprise removes the pasting by adding that private Model Context Protocol (MCP) server as a custom connector. It requires the Enterprise plan and access granted by Anthropic. On Kubernetes, Helm is the way to install the tunnel stack, the containers that run in your network.

1. An Owner creates the tunnel and its tokens under **Organization settings > Tunnels**.
2. The infrastructure team deploys the stack with Helm, using those tokens, with a route to the seating server.
3. The Owner adds the connector under **Organization settings > Connectors**.
4. Someone tests a tool call from Claude, the only sender that a tunnel domain accepts.